A freelance developer has been hired by a language school to connect its booking system to Zoom, and her first question is what kind of app to create on Zoom Marketplace. The App Types reference in the partner-built Zoom plugin for Claude, part of Anthropic's knowledge-work-plugins repository, says there are 3 kinds to choose from.

A **General App** is the flexible one, where the developer configures surfaces (the Zoom products the app interacts with), embeds (SDKs that place Zoom functionality in the app), OAuth and webhooks. A **Server-to-Server OAuth** app is for backend automation and involves no user authorization. A **Webhook Only** app receives events and has no API access.

To pick among them, she has to settle whether the booking system only listens for events, works in the background on the school's own account, or needs the configurable parts of a General App.